**We're rolling Claude out to our staff, and I assumed plugins were purely a personal thing each person adds. Can the company decide anything about them?**

It can. A Claude plugin packages skills, MCP connectors, and commands and agents as one unit, and an organization can manage plugins for its members in three ways. It can make a plugin available to members, have it installed by default, or make it required. On Team and Enterprise plans, an Owner also controls which plugin sources members see and whether members can add their own. The guide titled "Manage plugins for your organization" in the Claude docs covers these controls.